**Platform comparison: reading a 529 when JSON output schemas are involved**

A JSON output schema describes the structure that a model's JSON reply must follow. On Claude Opus 5.6 and Claude Sonnet 5.6, each organization has a share of time for compiling these schemas. Running through that share produces the error code `schema_compilation_rate_limit_exceeded`, but the HTTP status depends on where the request was sent.

| Platform | Status when compilation time is used up | Recommended response |
| --- | --- | --- |
| Claude API | 429 | Retry later, or send fewer different schemas |
| Amazon Bedrock | 529 | Send more slowly; more likely even with one schema |
| Vertex AI | 529 | Send more slowly; more likely even with one schema |

The advice to slow down also applies with HIPAA readiness or a customer-managed encryption key, since the error is more likely under those conditions even when only one schema is in use.

The table matters because 529 already has a general meaning. On the Claude API, a 529 (`overloaded_error`) points to high API demand or to service capacity being reached. Its neighbor, the 500 (`api_error`), points instead to a temporary Anthropic service issue or a bug in API processing. Both are first met with exponential backoff, meaning retries separated by progressively longer waits.

A developer who carries that general meaning over to Amazon Bedrock or Vertex AI can misread the situation. There, a 529 from Claude Opus 5.6 or Claude Sonnet 5.6 can mean that the organization's own schema compilation time is exhausted. Consolidating schemas may not be enough on those two platforms, so the sending rate is the thing to lower.